A chat interface built on the Claude API may sit empty for seconds while the model thinks, and showing readable text about that thinking is one way to fill the gap. The remedy has a condition: where a model delivers this text only after thinking has finished, as some do, none of the silent period is covered. The option in question is the readable summary, selected with the thinking configuration's `display` field. Anthropic's Thinking documentation covers the values, models and defaults.